**Example inputs on a tool are just metadata, so they're free, aren't they?**

No. The Claude API includes a tool's `input_examples` in the prompt, and every entry adds input tokens. Expect about 100 tokens for an example with a few flat values, like `{"location": "Tokyo, Japan", "unit": "celsius"}`, and about 200 tokens for one that contains nested objects.

By those estimates, three flat examples add roughly 300 input tokens, and three nested ones add roughly 600. Both per-example figures are approximate. The field is optional, and it is particularly useful for complex tools with nested objects, optional parameters, or format-sensitive inputs, so those are the tools to weigh it for first.